**Q: Checking my understanding before a refactor: if I never set `version` on a coordinator's agent entries in `anthropic_beta_agent`, reordering the list can bump them to newer versions. Correct?**

Correct. In the Anthropic Terraform provider, `version` in `multiagent.coordinator.agents.agent` selects the specific version of the referenced agent. When you omit it, the reference stays at whichever version was latest at the time you added the agent. If you had set `version` and later delete it from the configuration, the current version is kept. Two changes move an omitted version to the latest one: changing the entry's `id`, and changing the entry's position in the list. A reorder therefore moves each repositioned entry that lacks `version` to the latest version.